**Q: I'm building a planning assistant on Claude Sonnet 5.6 that should tell project leads how long their own engineers will need. How should I word the prompt?**

A: Request the timeline explicitly and state who is doing the work. When you hand Claude Sonnet 5.6 a task, its time estimates usually assume that the model itself carries out the work, which isn't the schedule your project leads are after.

A prompt along these lines covers both points:

```text
Plan the migration of our reporting service.
Include a timeline. Two of our engineers will do the work.
```

If you're moving this assistant from another model, include the estimate wording in your prompt review, since instructions written for a different model can work differently on Claude Sonnet 5.6.